**Q: So asset-comps writes up the standard of care separately for each competitor, correct?**

No, it does that once. The Research phase of the asset-comps skill, in Anthropic's anthropics/life-sciences repository, treats the treatment landscape as a single piece of work rather than repeating it per competitor. That landscape research covers four topics. The first is what the current standard of care (SOC) achieves, including the share of patients reaching treatment goals. The second is unmet needs, and the third is approved and in-development combinations. The last is why withdrawn or failed programs stopped. Items such as mechanism of action and development stage are the ones gathered for each competitor individually.